**Our pipeline submits batches, loads skills, and lets Claude use bash plus the advisor tool. How much of what gets stored is under our key?**

Everything you named is covered at rest. On Claude Platform, a customer-managed encryption key (CMEK) encrypts Batch API and Skills API data stored at rest, as well as MCP and tool configuration. It also encrypts tool data stored at rest by bash and the advisor tool (beta). If the pipeline grows, the other covered tools are web search, web fetch, code execution, text editor, computer use, browser use, structured outputs, MCP connector (beta), and context management (beta). Two limits apply: data that isn't at rest or has a TTL under 24 hours uses Anthropic's key, and structured outputs are turned off for Claude Fable and Claude Mythos models in CMEK organizations.